On the Claude Platform "Model cards" page, the Claude Haiku 3.5 and Sonnet 3.5 System Card is the only entry that links straight to a PDF file on www-cdn.anthropic.com. The link is https://www-cdn.anthropic.com/c7822cdc35ad788ec87e14b3a9d45010f1f86c38.pdf. The document gives detailed documentation of two models, Claude Haiku 3.5 and Claude Sonnet 3.5.